**Any working code I can read before writing my own self-hosted Claude Managed Agents worker from scratch?**

Read the workers that ship inside Anthropic's SDKs; they're meant to be used as references when you implement a worker against the Environments Work endpoints. All three are in repositories under the `anthropics` organization on GitHub:

| Language | Repository | Directory |
| --- | --- | --- |
| Python | `anthropic-sdk-python` | `src/anthropic/lib/environments` |
| TypeScript | `anthropic-sdk-typescript` | `src/lib/environments` |
| Go | `anthropic-sdk-go` | `lib/environments` |

A custom worker has to do what those SDK workers do, including acknowledging work items, sending heartbeats, downloading the agent's skills, and stopping each item at the end, so that code shows the behavior to match. Self-hosted workers for Managed Agents are in beta.